**List User Profiles (`GET /v1/user_profiles`)**

List User Profiles is the Claude API endpoint that returns the user profiles belonging to your organization. It is called with the `GET` method on the path `/v1/user_profiles`. When a request carries no sorting parameters, the most recently created profiles appear at the top of the results and older ones follow.

```http
GET /v1/user_profiles
```